Hardware-bound credentials, expiring tokens, cryptographic identity and network paths that do not exist, as opposed to paths that are merely inconvenient, make up a pattern identified in Anthropic's guide on Zero Trust for AI agents. The guide says this pattern is shared by the security controls that survive its design test. That test checks whether a control renders an attack impossible or only slows it with tedium, and it is named "impossible, not tedious."